New hires at a ski-resort booking company follow a setup checklist on their first day. The engineer who keeps that checklist wants one more line that gives everyone a way to reach Claude from the terminal, plus a link showing where the tool's versions are published.

The tool for this is `ant`, the command-line interface for Claude Platform. It installs with one shell command, which downloads the install script and pipes it to `sh`:

```bash
curl -fsSL https://platform.claude.com/install/ant.sh | sh
```

Releases of `ant` are published in the GitHub repository `anthropics/anthropic-cli`, at `https://github.com/anthropics/anthropic-cli/releases`, so that address is the link for the checklist. The install serves two later steps. Signing in with the CLI is how a developer authenticates on their own machine, and `ant messages create` sends a Messages API request from the terminal.